**A transcript-audit checklist for Claude Fable 5.1**

Prompts carried over from Claude Fable 5 should work well on Claude Fable 5.1 unchanged, so an audit looks for specific behavioral differences instead of assuming that everything needs rework. Anthropic's prompting guidance on these differences covers Claude Fable 5.1 and Claude Mythos 5.1. Read a sample of real transcripts and mark each item that appears.

**Agent loops**
- Does each turn contain only one tool call when several were independent?
- Does a turn end with work unfinished, or ask permission for something already requested?
- Does the lead agent sit idle while its subagents run?

**Code changes**
- Are there fixes or extensions nobody asked for, or more committed test files than the task needed?
- Was a whole file rewritten for a small change?

**Writing and vision**
- Is the prose long and dense, or a chat reply less structured than its content requires?
- Does a summary reuse retrieved wording without marking it as a quotation?
- Do answers about charts or dense images miss detail?

**History**
- Do client-side compaction summaries, which condense earlier conversation, lose constraints, decisions, or exact details?
- Do requests fail with `bound to a different conversation`, or does the harness edit earlier turns between requests? Keeping the history append-only addresses both.

**Effort level**
- At `low`, did the model answer from memory? Claude Fable 5.1 calls search and retrieval tools less often at that level.
- At `xhigh` or `max`, was a long deliverable slow, or did it hit `max_tokens`? Claude Fable 5.1 can think for longer before writing at those levels.